Kofi, a backend developer on Linux, already has Claude Code's Bash sandbox on, which isolates shell commands from his filesystem and network. He is tired of approving each test run. He also wants to decide what happens when the sandbox blocks a command.

`sandbox.autoAllowBashIfSandboxed` handles the first point: it runs sandboxed commands without a permission prompt. `sandbox.allowUnsandboxedCommands` handles the second: it either lets Claude retry a blocked command outside the sandbox or forbids that retry. Kofi decides to forbid it.

The sandbox works on macOS, Linux and WSL2. Both keys can go in any settings file, which means user (`~/.claude/settings.json`), project (`.claude/settings.json`), local (`.claude/settings.local.json`) or managed, the settings an organization deploys.